**Troubleshooting AI use in research, with remedies from AI Fluency for Scientists (beta)**

Each entry pairs a common complaint with the material that addresses it in AI Fluency for Scientists, a beta course on Claude Academy.

**Symptom: the answers are generic.**
The course explains that AIs tend to answer generically unless they have context about your work. Its part "Give AI the context and goals it needs" shows what to supply and how to make it persist between sessions. You end up with an AI that already knows your research, your methods and your goals, and you get five experiments to try with it.

**Symptom: the time savings stop when you leave the keyboard.**
In a chat you direct every step, so the AI saves time only while you are present. "Learn to work agentically" shows how to hand over an entire workflow and how to tell whether the result is trustworthy. Its outputs are a tested skill that performs part of your work as you would and an agent that reports on your field each week.

**Symptom: you cannot verify a response.**
The course teaches you to ask for answers you can check, with code, assumptions and sources on display. That ability sits beside two others: testing a handed-off workflow's result, and getting help analyzing sensitive data without sharing it.

**Symptom: a well-chosen request still gives poor results.**
How you work with an AI affects the outcome as much as what you ask for. "Build good habits for working with AI" provides seven habits, usable on any task with any AI tool, that keep you in control of your work and your decisions.